# Troubleshooting: List Connectors returns 404 or 400

**Symptom:** A call to `GET /v1/organizations/connectors`, the List Connectors endpoint of the beta Connectors API, fails instead of returning the organization's Connectors (its added remote MCP servers).

**Check the beta header first.** Without `anthropic-beta: ce-connectors-2026-09-16`, the endpoint answers `404`, the same response as for a path that does not exist. A correct URL therefore does not rule this cause out.

**Check the organization type.** Only Claude Enterprise organizations have the Connectors API. It is unavailable to Claude Platform (Claude Console) organizations and to any organization with HIPAA readiness enabled.

**Check `organization_id`.** This query parameter takes an organization's UUID or its `org_`-prefixed ID. Reading a different organization is possible only with a `read:compliance_org_data` or `read:org_audit` key that was created for all of a parent organization's linked organizations; such a key can name a child of that parent.

| Situation | Status |
|---|---|
| Value is neither a UUID nor an `org_` ID | 400 |
| Organization is not a child of the key's parent | 404 |
| Named organization does not have the Connectors API | 404 |
| Any other key names an organization that is not its own | 404 |

A key that has no organization of its own must pass `organization_id` on every request.

**Confirm the credential as well.** Three combinations are accepted: an Admin API key with `read:connectors`, an Admin API key with `read:org_audit`, and a Compliance Access Key with `read:compliance_org_data`. The last scope works only while the Compliance API is enabled, so a Compliance Access Key is not accepted here when that API is off.